Scores stay high on the test set for a legal-news digest's headline writer, so its developer plans to move the whole project to a cheaper Claude model, including the long-article summarizer that has no tests. The `/claude-api cost-optimize` workflow holds that an eval validates only the traffic class it covers, a traffic class being one distinct workload. Passing headline cases says nothing about summaries. Tradeoff levers, namely budgets, effort, model choice and multi-model architectures, can be validated on the headline path, but on the summarizer they are marked "needs an eval before applying", exactly as if the project had no eval. Free wins such as prompt caching remain safe to propose on both Claude API paths.